A higher price does not mean more recent knowledge in the Claude lineup. Claude Sonnet 5.6 and Claude Opus 5.6 have their most extensive, reliable knowledge through October 2026. For Claude Haiku 5.5, and for the costlier Claude Fable 5.2 and Claude Mythos 5.2, the equivalent date is June 2026, which is also where the training data of Mythos 5.2 ends. The measure that these per-model dates express is the reliable knowledge cutoff.